A camera-rental marketplace runs two help agents, one just moved to Claude Sonnet 5 and the other to Claude Opus 5. Before scheduling a cleanup of wording left over from the older models, the team lead asks for evidence that it pays.

Anthropic measured a prompt audit on a support-desk evaluation across two migrations. From Claude Sonnet 4.6 to Claude Sonnet 5, the audit cut the cost per ticket and accuracy stayed the same. From Claude Opus 4.8 to Claude Opus 5, it made Claude Opus 5 cheaper than with the unaudited prompts and also more accurate, a gain outside the noise.

The audit itself is the `prompt-audit` command of the Claude API skill. In Claude Code, the developer types `/claude-api prompt-audit` in each project and reviews the proposed diff of text written for a different model.